An open-source maintainer receives a hardening patch for her network daemon and plans to rewrite it in the project's house style. She assumes that a patch meant to improve security is safe, and that her rewrite inherits any review the original got.

Stage 1 (Default Attack Surface Reduction) of the attack-surface-analysis skill, in the Claude Security plugin for Claude Code, assumes neither. Its patches are gates, which put default-reachable but unused code out of an attacker's reach. Every gate patch is to be adversarially reviewed before it goes to validation, because a gate is new code and can introduce new bugs, including memory-safety bugs. The stage also has Claude say in its report that a rewrite of a gate, whether by the user or by a maintainer, is new code again and needs the same review. Her restyled version therefore has to be reviewed afresh.